**Q: We run an admin sync against the Claude Tag Slack endpoints and occasionally see 503s, but only on calls that ask for effective settings. Why, and is there anything else to know about that option when paging?**

The option is `include_inherited=true`, accepted by four endpoints in Anthropic's beta Organization API: List Slack Channels, Get Slack Channel, List Slack Workspaces and Get Slack Workspace. It makes `settings` report what applies in each channel or workspace. If a settings level cannot be read, the request fails with 503 instead of resolving values against that level. For paging, the two list endpoints tie the cursor to this option: a `page` cursor resumes only a request with the same `include_inherited` value, so keep it unchanged from the first page to the last.